**Q: Where's free cash flow in the initiating-coverage skill's cash flow statement? I looked at the bottom and didn't see it.**

It sits in the middle of the statement. The cash flow template in Task 2 of the initiating-coverage skill, part of the equity-research plugin in Anthropic's financial-services repository, places Free Cash Flow (FCF) directly after Cash from Investing and before financing activities begin:

```
INVESTING ACTIVITIES
Capital Expenditures
Acquisitions
Other investing

Cash from Investing

FREE CASH FLOW
  FCF Margin %

FINANCING ACTIVITIES
```

Investing activities contain three lines: capital expenditures, acquisitions and other investing. Free Cash Flow is paired with an FCF margin % row just beneath it.